**Which environment variables will my spawn script see? `ANTHROPIC_BASE_URL` is coming through empty, and I thought the poller filled it in.**

The poller doesn't set that one. For self-hosted Claude Managed Agents (beta), `ant beta:worker poll --on-work` claims work and calls your spawn script, which launches a sandbox for each session. It sets four variables for the script:

- `ANTHROPIC_WORK_ID`
- `ANTHROPIC_ENVIRONMENT_ID`
- `ANTHROPIC_SESSION_ID`
- `ANTHROPIC_ENVIRONMENT_KEY`

`ANTHROPIC_BASE_URL` gets to the script only when you have set it on the poller's host. `ANTHROPIC_WORK_SECRET` isn't among the four either. Your script reads that value from the work item's JSON on standard input.